A nightly job at a ticket-resale marketplace fetches the workspaces in its Claude Console organization, requests Claude cost for each one, and adds up the results. The sum keeps coming in below the organization's overall total.

One workspace is never visited. List Workspaces leaves out the default workspace unless the call passes this parameter:

```
include_default=true
```

With it, the list includes the default workspace, which has its own `wrkspc_` ID like the others. The job can then send that ID in the `workspace_ids[]` filter of the Usage and Cost Analytics API (beta, header `anthropic-beta: analytics-usage-cost-2026-08-24`), and the default workspace's spend joins the sum.

The loop could also be replaced with one cost request grouped by `workspace_id`, since rows for the default workspace carry its real ID. List Workspaces is then needed only for enumerating workspaces, still with `include_default=true`.